**What actually happens between Zoom's servers replying and my callback being invoked in the Zoom Windows SDK?**

The Zoom plugin's Windows message loop guide, in the partner-built part of Anthropic's knowledge-work-plugins repository, says the SDK relies on COM/Windows messaging for its asynchronous operations, and it describes four steps. First, an SDK thread receives the response from Zoom servers. Second, that thread posts a Windows message to the application's message queue. Third, the application has to process that message by calling `GetMessage()` or `PeekMessage()`. Fourth, the message is dispatched, and only then is your callback function invoked. The third step is your responsibility, so skipping it stops the chain before the callback runs.